**Standard data retention and human review as the remaining route**

Standard data retention combined with human review is how a business keeps serving end customers (its own customers) who lack eligibility for Enterprise Frontier Safeguards (EFS) or, on certain models, zero data retention (ZDR). This route applies when those customers can instruct Claude freely and receive open-ended output, which is the kind of product that Claude Platform calls a promptable offering.